# Letter to a New Teammate: Who Owns Which Agent Skill

Welcome aboard. Before your first ticket, here is how ownership works for the Agent Skills that we use through the Claude API.

Think of a Skill as a packaged capability. Instructions, scripts, and resources are arranged in a folder, and that folder widens the range of work Claude can handle. The API gives us two supplies of them: the ones Anthropic built in advance, and the custom ones we upload ourselves.

Visibility follows the supply. Any user can call Anthropic's pre-built Skills. A custom Skill, by contrast, is private to our workspace, so a sample request that you share with an outside developer can safely name a pre-built Skill, while one that names our custom Skill points at something private to us.

Upkeep follows the supply too. Anthropic maintains its own Skills, and we have nothing to upload for them. Ours are uploaded and looked after through the Skills API. Its reference comes in two parts, and you will want both: one describes the CRUD operations (create, read, update, delete) for Skills, and the other describes version management.

When you want an inventory, call the List Skills endpoint. Its results mix both supplies, Anthropic's and ours. Pass the `source` parameter when you want to narrow the list to one of them, for example when you are reviewing only what our team has uploaded.

One last point concerns retention. Using Agent Skills through the API does not qualify for zero data retention (ZDR). Skill data is retained according to the standard policy, so describe the feature that way if a colleague asks how it is handled.